The Measure step of `/claude-api preserved-thinking-migration` takes the multi-turn sessions captured from your application and replays them with `"drop_block"`. It then reports three things: which conversations lose `thinking` blocks, the turn at which the loss happens, and the reason. Measure is the third of five steps in this subcommand of the `claude-api` skill in Claude Code. The replays are real Messages API requests billed at the model's normal rates, sent after you approve the stated cost.